The bufo character pack for the desk pet in Anthropic's claude-desktop-buddy repository can be installed in two ways. One is to drag the `characters/bufo` folder onto the Hardware Buddy window. The other is to flash the pack over USB with the repository's script, passing the folder as the argument:

```bash
python3 tools/flash_character.py characters/bufo
```